**Four audiences compared in the S&P Global tear-sheet skill**

A tear sheet is a short single-company profile. The skill that generates one in the S&P Global plugin, part of Anthropic's anthropics/financial-services repository, serves four audiences, and some of its rules vary among them.

| Audience | Default length | Forward multiples named as primary valuation reference |
|---|---|---|
| Equity Research | 1 page (density is the convention) | Yes |
| IB / M&A | 1-2 pages | Yes |
| Corp Dev | 1-2 pages | Yes |
| Sales / BD | 1-2 pages | Not named |

**What differs.** Page lengths are defaults that the user can override. If content exceeds the target, the reference file for that audience specifies which sections to cut first. The audience also appears in the filename pattern `[CompanyName]_TearSheet_[Audience]_[YYYYMMDD].docx`, as in `Nvidia_TearSheet_CorpDev_20260220.docx`.

**What stays the same.** Claude is told to read `/mnt/skills/public/docx/SKILL.md` for docx creation with docx-js via Node, to save the result in `/mnt/user-data/outputs/`, and to present it to the user. When the S&P Global tools return both trailing and forward (NTM, next twelve months) multiples, both must be shown. A deal value returned by the M&A tools must be printed, and "Undisclosed" is only for deals where the tools genuinely return no value.

**Numbers across versions.** If several tear sheets are generated for one company, such as equity research and IB/M&A versions in the same session, net debt, revenue, EBITDA, margins and growth rates must match exactly. Claude reuses the same retrieved values and does not re-query or re-compute for each report. To reduce discrepancies, it also takes pre-computed fields from the tools, such as net debt, EBITDA or FCF (free cash flow), directly, computing by hand only when the field is not returned.